**`web_search` filtering under `limited` networking**

`web_search` in Claude Managed Agents became subject to the environment's host list on October 7, 2026. In a cloud environment with `limited` networking, the tool omitted results from any host that `allowed_hosts` does not match. With no hosts listed at all, `web_search` returned no search results and `web_fetch` returned no pages. Turning on `allow_package_managers` or `allow_mcp_servers` does not help, since neither setting adds hosts for these two tools.